The PIN an agent should enter to join a Zoom Cobrowse SDK session reaches the customer's page as `payload.pincode`, and the customer then passes it along:

```javascript
session.on("pincode_updated", (payload) => {
  // IMPORTANT: this is the PIN agent should use
  alert(`Share this PIN with agent: ${payload.pincode}`);
});
```

Other moments in the session are reported through the same `session.on(...)` subscription, under the names `session_started`, `agent_joined`, `agent_left` and `session_ended`. In the zoom-cobrowse-sdk skill's customer example, the event that carries the PIN is `pincode_updated`.